A team that works in SharePoint, OneDrive, Outlook and Teams can reach all four from inside Claude through a single plugin. That plugin is Microsoft 365, offered in the Claude Marketplace at claude.com/marketplace. Its listing reads, "Access SharePoint, OneDrive, Outlook, and Teams directly in Claude," and it is one of ten plugins under the "Most popular" heading.